**Hi, new here. Our app reaches Claude through Google Cloud's endpoint, and a teammate mentioned Workload Identity Federation. Should I go set that up in the Claude Console?**

For that traffic, no. The Workload Identity Federation setup is meant for workloads that send requests straight to the Claude API. If a call goes to Claude through a cloud platform's own endpoint, you authenticate with that platform's credentials. Claude Models on Google Cloud (Anthropic managed), for example, takes Google Cloud credentials.

The confusion is understandable, since Google Cloud is also a supported identity provider for federation. What decides it is the endpoint you call. A workload running on Google Cloud that calls the Claude API directly can federate, trading its Google-issued JWT for a short-lived Anthropic token.